**Interview question: enforcing one setting across Claude Tag channels**

*Prompt.* You must keep one setting consistent on several Slack channels using the Claude Tag API (beta, Claude Enterprise organizations only), and log when channels drift. How do you apply the setting, and how far do you trust `updated_at`?

*A strong answer on applying it.* Set Up Slack Channel, called with Slack's workspace and channel IDs, is safe to send to a channel that is already set up. It applies whatever settings the request contains, leaves the others as they were, and returns the channel. The candidate sends only the one setting, and knows that the `200` status looks the same for an existing channel and a new setup.

*A strong answer on drift.* The candidate treats the timestamp (`updatedAt` in Java and PHP, `UpdatedAt` in C# and Go) as a hint with errors in both directions.

- **It moved.** A setting may have changed through the API, in claude.ai or in Slack, and the script's own write is one such change. The cause may also be a change that no response shows. The right reaction is to read the channel again and compare.
- **It didn't move.** A Claude Tag Bundle may still have been attached or detached, because that doesn't move the timestamp by itself. A person may also have changed the reply mode of a channel shared across workspaces of an Enterprise Grid, which might leave it untouched.

*Follow-up.* Asked how to monitor Bundles, the candidate checks where each Bundle is attached instead of watching channel timestamps.

*Weak answers* log "setting changed" on every newer timestamp, or skip all checks when the timestamp is equal.